Resuming a Claude Code cloud session from another supported surface works because Anthropic stores its transcript; prompts, responses and tool results are sent to `api.anthropic.com`. Checkouts, build artifacts, secrets and the files a session writes or changes can meanwhile remain on machines you provision. That split describes a self-hosted environment, an off-by-default public beta for Team and Enterprise plans. One exception concerns secrets: those that sessions send can reach Anthropic when a self-hosted Agent Proxy, which needs Claude Tag and is in public beta, is in the path.